**Complete list, please: where does Claude Haiku 5.5 run?**

Claude Haiku 5.5 is available on seven platforms. Here they are, each with the model ID it uses:

- Claude API: `claude-haiku-5-5`
- Amazon Bedrock: `anthropic.claude-haiku-5-5`
- Amazon Bedrock (bedrock-runtime): `global.anthropic.claude-haiku-5-5`
- Claude Platform on AWS: `claude-haiku-5-5`
- Claude Models on Google Cloud (Google managed): `claude-haiku-5-5`
- Claude Models on Google Cloud (Anthropic managed): `claude-haiku-5-5`
- Microsoft Foundry: `claude-haiku-5-5`

Five of the seven share the plain ID. Only the two Amazon Bedrock entries add a prefix, so those are the ones to double-check when you copy a configuration from one platform to another.